**Checking whether a review case is still open**

Code that compares a review case's state directly to the string `"open"` will never match, because the word sits one level down, under a `type` key. The Claude API's beta List Review Cases endpoint accepts the plain values `open` and `closed` as a query filter, but each case in the response reports its state as a nested object. To learn whether Anthropic is still waiting for a response about the flagged messages, read `type` inside the case's `status` object.

```json
"status": {"type": "open"}
```